**Does binding an admin token to a sandbox workspace make it safer?**

*My plan: bind our `org:admin` OAuth token to a throwaway workspace so that a buggy script can only damage that one.*

The binding gives you no such fence. On Anthropic's Admin API endpoints, an `org:admin` token isn't confined to the workspace it's bound to, so the script could still act beyond the sandbox. The binding does cost you one thing: a token bound to any workspace other than the Default Workspace can't use the organization webhooks endpoints at `/v1/organizations/webhooks`. If the script manages organization webhooks, give it an Admin API key (`sk-ant-admin...`), a token bound to the Default Workspace, or a token bound to no workspace.